A systems administrator, Fatima, has to write the small program that prepares the company sandbox before any of Claude Code's self-started processes run. She wants to know what shape it must take.

For `CLAUDE_CODE_PROCESS_WRAPPER` (Claude Code v2.1.208 or later, ignored on Windows), the corporate launcher is an executable script at an absolute path, such as `/opt/corp/launcher`. Claude Code runs it with the full Claude Code command as its arguments. The script does the organization's setup and must end with `exec "$@"`, so that it replaces itself with Claude Code:

```bash
#!/bin/sh
# Your organization's setup: enter the sandbox, apply
# network controls, or inject credentials.
exec "$@"
```

Fatima makes it executable with `chmod +x`. A launcher that forks a child and exits leaves an orphaned Claude Code process that the background service can't track, and agent view marks that session as failed.